Kofi wrote a file defining a code-review helper of his own for Claude Code and asked Claude to use it. He got an error, though the file was plainly in his project. With several such files around and no hint about which was at fault, he began removing lines one at a time to see what changed.

His helper is a custom agent, and Claude Code had skipped its file. Version 2.1.359, released January 5, 2027, improved the error for a custom agent whose file was skipped: the message names the file and says why it was skipped. Kofi can open the file that the error names and fix the reason it gives, with no trial and error. If his error lacks those details, `claude --version` tells him whether he is on an older release.